**Five assumptions to drop before setting up CMEK on Claude Platform**

Customer-managed encryption keys (CMEK) encrypt covered Claude Platform data with a key that you manage. These assumptions overstate or misread that coverage.

**Attaching the key re-encrypts what is already stored.** Data written before your key takes effect stays under Anthropic's key. Backups and snapshots do inherit your key.

**Information about people must be covered.** Account data for users in your organization, including names, email addresses, and profile pictures, is encrypted with Anthropic's key. User profile fields such as `name` and `metadata` are too. Don't store sensitive personal data in profile `metadata`.

**A feature that still works must be using my key.** Availability says nothing about which key is used. Features that store data outside your key stay available, with that data under Anthropic's key. You can turn some of them off in **Settings**, but not all: no setting disables Claude Console feedback, the ratings and comments that members choose to send with the **Feedback** option.

**Anthropic can never preserve a record under its own key.** In three narrow cases Anthropic can preserve specific records, and those records are encrypted with Anthropic's key.

**Every new feature is covered automatically.** Some beta and research preview features are explicitly listed as covered, but one that isn't listed might not be. The published list of features that are turned off or changed is also not exhaustive. Review it with your team before you set up CMEK.